Two products at a wedding-venue marketplace use the same internal availability tools: a background agent that drafts proposals and a chat widget that calls Claude directly. After a suspected key theft, the developer halted the containers behind the private link and wonders what still points at those tools.

With an MCP tunnel on Claude Platform (research preview), the next breach-response step is detaching the upstream MCP servers, meaning the tool servers behind the tunnel. This happens in two places. The servers are removed from any Managed Agent sessions that use them, which covers the proposal agent. Their URLs are also no longer passed in the `mcp_servers` block of Messages API requests, which covers the chat widget.

Detaching comes after stopping the tunnel stack and before archiving the tunnel. Claude Enterprise follows a separate procedure.